**What a Claude Science mirror URL may contain**

Systems administrator Beatriz normally reaches her institute's package server with an address that has her login built in and a token tacked on after a question mark. She plans to paste it into Claude Science so researchers use the same server.

That address does not fit. The Claude Science package mirror settings, one for the conda channel and one for the Python (pip) package index, hold an HTTPS URL made of scheme, host, any non-default port and path. They do not accept a username or password, a query string or a fragment. A URL such as `https://mirror.example.org:8443/simple` has the right form.

After a change, the Compliance API feed (`GET /v1/compliance/activities`) reports the URL as saved, in the `claude_science_package_mirror_conda_channel_changed` or `claude_science_package_mirror_pip_index_changed` update of a `ClaudeOrganizationSettingsUpdated` activity.